**Never switched algorithms? Then accept ES256 alone**

An app using Sign in with Claude (beta) that has never been switched to RS256 receives ID tokens signed with ES256, and its JWT library should allow nothing else. A switched app allows RS256 alone. Accepting every algorithm that the discovery document names is the setting to avoid in both cases. Along with the algorithm, the library must have Anthropic's public keys in order to check the signature. To find them, read the discovery document and follow its `jwks_uri`.